**Checking a tool loop for mixed responses**

A tool loop tested against Claude Opus 5.5 may have encountered fewer responses that call two kinds of tool together. After migration, such responses become more frequent, so applications that offer both kinds should review how their loop handles them. The pattern in question is a single response that calls server tools as well as client tools, which Claude Opus 5.6 produces more often than Claude Opus 5.5.